**Wasn't it Carta that tripled its citations using AirOps?**

That was Chime. According to Anthropic's AirOps case study, Chime saw a 3x citation increase along with an 89% time reduction in content creation. Carta's results were different: it quadrupled quarterly top-of-funnel output from 5 to 20 articles, a 300% content velocity increase, and had a 75% citation rate on AirOps-built pages. A third customer, LegalZoom, cut its Reddit response workflows from 48 hours to under 30 minutes. All three were customers on the AirOps platform, where Claude generates and evaluates marketing content.